The two values available for `prefix_mismatch_behavior` in a production Claude API integration decide what happens when a thinking block's recorded conversation differs from what was sent. `"error"` fails the request loudly and fits a harness in which a mismatch can only mean a bug. `"drop_block"` degrades: the reasoning after the edit point is lost and serving continues, which makes it a stopgap. The choice applies to models with preserved thinking, including Claude Fable 5.1 and Sonnet 5.5+. While any measured cause of mismatches is still unfixed, `"error"` stays out of production.